**Q: Our developers write code much faster with AI now, but releases don't seem to arrive any sooner. Does Anthropic have a view on why, and do we need to overhaul the whole pipeline?**

Anthropic's article "The path to an AI-native SDLC: where and how to start" (December 17, 2026) describes this pattern. It argues that speeding up one stage of the software development lifecycle isn't enough, because AI-assisted coding gets more work moving and that work then backs up at code review and release evidence. The authors say you don't have to change everything at once. Their advice is to find the stage where work waits the longest, fix it with one team, and then move to the next one.